At a retail chain's head office, security manager Grace gets two requests in one week. The merchandising team wants to use Model Context Protocol (MCP) servers in their daily work, and the chief information officer wants one access policy for MCP that holds across the whole company. Grace has been tracking approvals in a spreadsheet.

Both requests point to the same MCP authorization extension, Enterprise-Managed Authorization. It is the recommended choice when enterprise employees access MCP servers at work, and also when an organization wants to enforce MCP access policy organization-wide. It suits these cases because access control is centralized in the enterprise identity provider (IdP), and employees reach MCP servers through that IdP. Grace should check client support first, because the extension needs explicit support from each MCP client and is never enabled by default.